To decompose rollups in a TRES Finance export, the hashes of the rollup parents have to be supplied as a list of strings in the `identifier_In: [String]` variable on the `transaction` GraphQL query. Omitting that list yields an empty report. The report in question has the `exportFormat` value `ROLLUP_BREAKDOWN`, and the requirement is documented by the tres-report-create skill of the TRES Finance plugin for Claude Code.